**Risky steps under async tools**

A risky step is an action such as a deploy, a refund or a payment that needs an approval or a check beforehand. With async tools on the Claude Messages API, Claude doesn't pause while a slow call is marked `"running"`, so it can call the risky tool while the approval or check is still outstanding. The application's code is therefore the main safeguard and has to enforce the order. How Claude interprets a tool result must not be the thing that holds the step back.